**I've led projects for years without direct reports, and I keep wondering how leadership changes once producing code costs so little. What does Ryan Law's claude.com webinar promise on that?**

The listing for "Back to Individual Contributor (IC)", scheduled for December 17, 2026, says attendees will learn what good engineering leadership looks like "when code is cheap". It names three topics under that heading: what to measure, how to review, and how to influence without having a team under you. An individual contributor (IC) is an engineer in that last position, with no team to manage. Ryan Law, Senior Principal Software Engineer at Grab, is the speaker for this entry in the Guest Lecture Series on Engineering Leadership.